Changing models partway through a spoken conversation with Claude does not require leaving it. The user selects a model by name, Haiku or Opus for instance, and does not specify which generation of it to run. The plan determines the options, and Claude Fable is currently not among them. The control for this is the model selector, reached with a tap or click while in the beta voice mode of the Claude apps.